Boxes around nutrition panels keep landing in the wrong place in a grocery-scanning app. Its developer had prompted Claude with "Return bounding box coordinates between `0` and `1000`," because the app's overlay layer works on a size-independent scale.

That prompt asks for normalized coordinates, and Claude does not work well with them. Claude performs best with absolute pixel coordinates that the prompt requests explicitly. A Claude API request should use wording like this:

"Return the bounding box of each table as `[x1, y1, x2, y2]` (top-left and bottom-right corners) in pixel coordinates."

The overlay can keep its scale, since the conversion belongs in application code. In Python, using the size of the image after Claude's resize and before its padding:

```python
x_norm = x / resized_width * 1000
y_norm = y / resized_height * 1000
```